# Briefing: the communication principles in draft-response

**Subject.** The draft-response skill belongs to the customer-support plugin in Anthropic's anthropics/knowledge-work-plugins repository on GitHub. It produces professional, customer-facing drafts fitted to the situation, the customer relationship and the communication context, and it includes a set of best practices for such writing.

**The seven core principles.**

1. *Lead with empathy.* Acknowledge the customer's situation before jumping to solutions.
2. *Be direct.* Get to the point, bottom-line-up-front.
3. *Be honest.* Never overpromise, never mislead, and never hide bad news in jargon.
4. *Be specific.* Use concrete details, timelines and names, and avoid vague language.
5. *Own it.* Take responsibility when appropriate, saying "we" rather than "the system" or "the process".
6. *Close the loop.* Give every response a clear next step or call to action.
7. *Match their energy.* Be empathetic first with a frustrated customer and enthusiastic with an excited one.

**The standard shape.** For most customer communications, though not necessarily all, the skill sets out four parts with a size for each.

| Part | Size | Role |
|---|---|---|
| Acknowledgment / Context | 1-2 sentences | Acknowledges what the customer said, asked or is experiencing |
| Core Message | 1-3 paragraphs | Delivers the main information, answer or update |
| Next Steps | 1-3 bullets | States what the sender will do and by when, what the customer must do if anything, and when they will hear back |
| Closing | 1 sentence | Signs off warmly but professionally and reinforces availability |

**How the two relate.** The opening acknowledgment corresponds to leading with empathy, and the Next Steps bullets correspond to closing the loop.